Imagine a cloud administrator who has made a bucket, a key that encrypts it, and custom roles, yet Anthropic has not been given access. The fourth item is still missing: grants to Anthropic's accounts, which are what open the bucket to Anthropic. All four customer-created items are needed when Google Cloud Storage serves as customer-owned storage for the Enterprise Frontier Safeguards (EFS) beta.